When just the first five pages of a PDF are needed as their own document, the range `1-5` goes after `--pages .` and the new filename follows `--`. Running the command on input.pdf yields a file called pages1-5.pdf that holds pages 1-5. This page-range split is performed by qpdf, as documented in the pdf skill of Anthropic's anthropics/skills repository.

```bash
qpdf input.pdf --pages . 1-5 -- pages1-5.pdf
```